Know-your-customer (KYC) screening with the KYC Screener plugin for Claude is meant to begin by turning an onboarding packet, whether from an investor or a client, into structured data. Identity, ownership, control, source of funds and an inventory of the documents each end up as structured KYC fields. The skill that handles this opening step is named `kyc-doc-parse`.